**The `"app"` scope in bootstrap rules**

`"app"` is a key that scopes a rule to one Office host in the Claude in Office Python bootstrap reference server, published in Anthropic's anthropics/financial-services repository. Its value is `"word"`, `"excel"` or `"powerpoint"`. The server works out the host by parsing the `X-Claude-User-Agent` header, which the add-in sends with its request.

```
"app": "word" | "excel" | "powerpoint"
```